# Worked example: logging Plugin and Slack set-up errors from Claude Tag

An engineer maintains a script that calls the beta Claude Tag organization API to update a list of Plugins and to set up Slack channels. The script needs a useful log line for each failure, built from the error's `details` object.

**Case 1.** An update adds three Plugin identifiers, and the first and third name no Plugin available to the organization. The API returns HTTP 400 with `plugin_not_available`. In `BetaPluginNotAvailableErrorDetails`, the `plugin_ids` array holds those two identifiers, the first before the third, because the order follows the request.

**Case 2.** A later update adds an entry that would take the list past the limit on distinct entries. The status is again 400, but the code is `plugin_limit_exceeded`, and `BetaPluginLimitExceededErrorDetails` contains nothing except that code.

**Case 3.** A channel set-up request fails. Three codes cover this: `slack_channel_set_up_environment_not_found`, `slack_channel_set_up_settings_conflict` and `slack_channel_set_up_settings_refused`. Whichever arrives, the details include `slack_channel_id`, the `slch_`-prefixed identifier of the channel the request set up. For `slack_channel_set_up_settings_refused`, the channel stays set up with every setting unset.

One function covers all three cases:

```python
SET_UP_CODES = {
    "slack_channel_set_up_environment_not_found",
    "slack_channel_set_up_settings_conflict",
    "slack_channel_set_up_settings_refused",
}

def describe(details):
    code = details["error_code"]
    if code == "plugin_not_available":
        return f"{code}: {', '.join(details['plugin_ids'])}"
    if code in SET_UP_CODES:
        return f"{code}: {details['slack_channel_id']}"
    return code
```

Case 2 reaches the last line, since the code is its only field.